# Lab notebook: one prompt to Claude on Bedrock, sent with `ant` and with cURL

**Aim.** Compare how much each command-line tool makes me spell out when calling `us.anthropic.claude-opus-5-6` on the US regional (CRIS) endpoint of Amazon Bedrock's `bedrock-runtime` service.

**Region.** I picked `us-west-2` because the `us.` model ID prefix covers it. An ID starting with `au.`, for a model that takes that prefix, would call for a region such as `ap-southeast-2`.

**Trial 1: the `ant` CLI.**

```bash
ANTHROPIC_BEDROCK_REGION=us-west-2 ant messages create \
  --model us.anthropic.claude-opus-5-6 \
  --max-tokens 1024 \
  --message '{role: user, content: "Hello, world"}'
```

An environment variable, `ANTHROPIC_BEDROCK_REGION`, names the region. Three flags give the model, the token limit and the user message.

**Trial 2: cURL against the InvokeModel API.**

```bash
curl https://bedrock-runtime.us-west-2.amazonaws.com/model/us.anthropic.claude-opus-5-6/invoke \
  --aws-sigv4 "aws:amz:us-west-2:bedrock" \
  -u "$AWS_ACCESS_KEY_ID:$AWS_SECRET_ACCESS_KEY" \
  -H "x-amz-security-token: $AWS_SESSION_TOKEN" \
  -H "content-type: application/json" \
  -d '{
    "anthropic_version": "bedrock-2023-05-31",
    "max_tokens": 1024,
    "messages": [{"role": "user", "content": "Hello, world"}]
  }'
```

**Observations.**

| Item | `ant` | cURL |
|---|---|---|
| Region | `ANTHROPIC_BEDROCK_REGION` | hostname and the `--aws-sigv4` string |
| Model | `--model` | URL path, between `/model/` and `/invoke` |
| Token limit | `--max-tokens` | `max_tokens` in the body |
| Prompt | `--message` | `messages` in the body |

With cURL, I write the authentication out in full: `--aws-sigv4` signs the request, `-u` passes the access key ID and secret key joined by a colon, and `x-amz-security-token` carries the session token. The JSON payload, declared by `content-type: application/json`, has three fields and no `model` among them.

**Caution.** Swapping in a model numbered 4.6 or lower raises an API version question, because those models don't support `2026-10-21` on Bedrock.